A forum moderation assistant queues up a pasted post, then asks Claude a question about it. Claude declines. The developer rewords the question and is surprised that the pasted post goes out again.

This is how the SDK thread helper for message threads (beta, Claude API) treats staged messages, meaning ones added but not yet kept as part of a turn. After `stop_reason: "refusal"`, the helper takes back only the messages passed to that call. Messages added with `thread.append(...)`, or supplied when the helper was created, stay staged and travel in the next create request. The method is `thread.Append(...)` in C# and Go and `$thread->append(...)` in PHP.

She has two options. If the question caused the refusal, she sends a rephrased one. If the staged post caused it, she takes the helper's params (`thread.params` in Python, the fields and conversation for a new thread) and starts a new thread without that message.